Claude Code's Read tool returns every cell of an `.ipynb` Jupyter notebook together with the cell outputs. If the cells add up to more than 256 KB, or to more than the token limit for a single Read call, the tool returns an error instead. On Claude Code v2.1.346 or later, Claude can follow up by reading a range of cells with the `offset` and `limit` parameters. Read refuses a notebook file over 100 MB.